`mcp__claude_ai_Apollo_MCP__apollo_mixed_people_api_search` is the tool with which the `/apollo:prospect` skill of the Apollo plugin for Claude Code and Cowork finds decision makers. The skill supplies `person_titles` and `person_seniorities` taken from the user's ideal customer profile (ICP), limits `q_organization_domains_list` to the domains of the companies it has already enriched, and sets `per_page` to 25.